**What's the minimal Python to create a batch of Claude requests? I can't work out where the typed helpers are imported from.**

The two helpers live in different modules of the Anthropic Python SDK. `Request`, the wrapper for one batch item, comes from `anthropic.types.messages.batch_create_params`. `MessageCreateParamsNonStreaming`, which holds the Messages parameters, comes from `anthropic.types.message_create_params`. The Message Batches API call itself is `client.messages.batches.create`:

```python
import anthropic
from anthropic.types.message_create_params import MessageCreateParamsNonStreaming
from anthropic.types.messages.batch_create_params import Request

client = anthropic.Anthropic()

message_batch = client.messages.batches.create(
    requests=[
        Request(
            custom_id="my-first-request",
            params=MessageCreateParamsNonStreaming(
                model="claude-opus-5-6",
                max_tokens=1024,
                messages=[{"role": "user", "content": "Hello, world"}],
            ),
        )
    ]
)

print(message_batch)
```

This submits one request to Claude Opus 5.6. Add more `Request` entries to the list for a larger batch, each with its own unique `custom_id`.